Before rolling out per-team Claude Code rules, an Owner named Luis builds a spreadsheet of who belongs to which group and tries to work out by hand what each person will get.

The admin page answers this directly. For group configurations in Claude Code server-managed settings (Enterprise plans only, and not yet with HIPAA enabled), **Check effective settings** sits at the bottom of **Organization settings > Claude Code > Managed settings** on claude.ai. Searching for a member shows which configuration that person would receive.

Luis looks up three kinds of people:

* a member from each group
* a member of several groups, who should get the highest-ranked configuration
* a member who matches no group configuration, who gets the **Everyone else** catch-all if one is set

He can do this before switching to group-based mode, while members still receive the organization-wide configuration.